**Downside tolerance in /demand-intake**

The downside-tolerance question, number 10 in the `/demand-intake` skill of Anthropic's claude-for-legal repository, looks at what sending a demand letter could cost the sender. It covers four areas: reputational exposure if the dispute becomes public; precedent risk, meaning whether the letter sets a pattern that affects other matters; regulatory or disclosure implications, such as whether this kind of dispute becomes a 10-Q item; and insurance implications, specifically whether sending the demand without tendering waives coverage.